A contracts manager has finished reviewing a vendor agreement and wants a short note for the colleague who requested it. She isn't sure what marking belongs at the top. The stakeholder-summary skill, part of the commercial-legal plugin in Anthropic's claude-for-legal GitHub repository, turns a completed contract review into a short business summary and settles this through configuration. It tells Claude to prepend the work-product header taken from the `## Outputs` section of this file:

```
~/.claude/plugins/config/claude-for-legal/commercial-legal/CLAUDE.md
```

The header is not the same for everyone. It differs by user role, and the role is set out in the `## Who's using this` section. So the marking on her summary depends on the role recorded in the plugin's configuration, and a colleague in another role may get a different header.